**Q: My Remote Control sessions in Claude Code show up with names like `myhost-graceful-unicorn`. Cute, but can I swap the first part for something I pick?**

Yes. When a Remote Control session has no explicit name, Claude Code generates one, and the prefix defaults to your machine's hostname, which is where `myhost` comes from. Set `CLAUDE_REMOTE_CONTROL_SESSION_NAME_PREFIX` to use a different prefix:

```bash
export CLAUDE_REMOTE_CONTROL_SESSION_NAME_PREFIX="build-box"
```

Adding that line to `~/.bashrc` or `~/.zshrc` applies it to every session. For a one-off change, the `--remote-control-session-name-prefix` CLI flag sets the same value for a single invocation. The prefix is for auto-generated names, so it comes into play only when you haven't supplied an explicit session name.